Picture a workload whose projected-token volume was never mounted, or was mounted somewhere other than the configured location. Its first Claude API request through Workload Identity Federation fails with a file-not-found error. The timing follows from how the Anthropic SDK works: it opens the identity token file lazily, at the moment it exchanges the JWT for an Anthropic token. The error means that nothing exists at the path stored in `ANTHROPIC_IDENTITY_TOKEN_FILE`, so mount the volume and make the variable match the mounted path.